**I assumed updates always preserve nested keys I don't mention. After I changed the `type` of `workflows`, my agent list wasn't kept. Why?**

That assumption holds only while the member's `type` stays the same. In Claude Managed Agents (beta), an `agents.update()` that sends a `multiagent_20261001` block to an agent already using that type is merged level by level. There is an exception: a member sent with a `type` different from the stored one, such as `enabled` in place of `disabled`, is replaced whole. Nothing stored inside the old member carries over.

For `workflows`, the member that controls dynamic workflows, this means the update that flips the type must also carry the member's `inline_agents` and `predefined_agents`. Send the member in its complete intended form whenever its `type` changes.